About one screen of text tells a user what a comparison of latency changes on their Claude API workload involves: the runs, their order, the time needed, a price given as a range, and the outcome they will hold afterwards. Alongside it, the included changes, the excluded ones with reasons, the budget and the cost limit get settled. A user who already named a budget and asked not to wait skips the review. In the measured latency search this opening stage is called agreeing the plan.